**Quick one: which client option turns on OpenTelemetry spans in the Anthropic Go SDK?**

The step happens in your application: it registers an OpenTelemetry tracer provider, the component that OpenTelemetry uses to create traces. With a provider registered, the Anthropic Go SDK emits one span for every request it sends, such as the request behind a `client.Messages.New()` call. A span is the record of a single operation within a trace. Those spans can then be sent on to your observability platform, and Anthropic's guide "Set up OpenTelemetry with the Anthropic SDK" explains that part.